A developer of a warehouse inventory chatbot has four terminal tabs open. In one he signs in to manage his Claude Console organization, assuming the elevated access stays confined to that tab while he keeps working in the others.

The assumption is wrong about the active profile. This command requests the `org:admin` scope, which allows changes across the organization:

```bash
ant auth login --profile admin --admin
```

It also makes `admin` the `ant` CLI's active profile, and his other shells share that setting. Until he switches back, any client in those tabs that relies on the active profile, including the `ant` CLI itself, can run as an admin. Running `ant profile list` before signing in shows the current profile with an asterisk. If that was `default`, he restores it with `ant profile activate default`.